For a subtitle-translation tool on the Claude API, an engineer drafts a grid of setups to time. It lists only models smaller than the one in use, plus a few older ones from memory.

A model x effort x thinking sweep lays the grid out another way. It takes every current-generation model that the account can call, above the current model as well as below. Each model is crossed with every effort level that it accepts and with the thinking settings that it accepts: on, off, or up-front thinking off. These are read from the Models Overview, Effort Parameter and Thinking documentation. Older models enter only if the project runs one now or the engineer specifically wants them. Every other lever stays at its baseline setting, the value in the current setup, while this sweep runs.